# Threat model: a long-lived Entra token that can be exchanged for Claude API access

**Asset.** An Azure workload with a managed identity holds a JSON Web Token from Microsoft Entra ID. Under Anthropic's Workload Identity Federation, that token can be exchanged at `POST /v1/oauth/token` for an Anthropic access token.

**Threat.** The Entra token leaks and someone else presents it.

**Exposure window.** The issuer setting `max_jwt_lifetime_seconds` caps the token lifetime Anthropic accepts, and a higher cap keeps a leaked token exchangeable longer. For managed identities the cap has to be `86400` seconds.

**Can the window be narrowed?** Keeping the issuer at its 1-hour default breaks the legitimate workload. Azure issues these tokens with up to 24 hours from `iat` to `exp`, caches one per resource for that period, and exposes no way to force an early refresh. The exchange then fails with an opaque `401` `authentication_error` reading `Authentication failed`.

**Preventive control.** The federation rule determines which identities can exchange a token, and a tight `oid` match limits them. Its `match` block looks like this:

```json
"match": {
  "audience": "<APP_ID>",
  "claims": {
    "oid": "9f8e7d6c-1a2b-3c4d-5e6f-...",
    "tid": "<TENANT_ID>"
  }
}
```

The managed identity's object ID goes in `claims.oid` and the tenant ID in `claims.tid`. One level up, `audience` holds the client ID GUID of the app registration representing the Claude API, which is the form v2.0 tokens use. Decode a real token and copy its `aud` value exactly.

**Response control.** When a leak is discovered, disable the federation rule.